**Why hook receipts and `sessions_completed_total` disagree**

Comparing `post-session` hook receipts one for one with the runner's `sessions_completed_total` counter makes you undercount completions in a Claude Code self-hosted environment (Team and Enterprise plans, public beta). The two label certain endings differently. When a session is released, hits a startup timeout, is deassigned by the server, or is archived or deleted and the poll notices first, the Prometheus counters call it `completed` because the runner gave the slot back cleanly. The hook calls each of those `interrupted`, and the value arrives in its `CLAUDE_RUNNER_EXIT_REASON` variable.